The cohort retention pattern in the `sql-queries` skill, from the data plugin in Anthropic's knowledge-work-plugins repository, groups users by the month of their first activity, called the cohort month. Monthly activity is attached with a `LEFT JOIN` on `user_id`. For each cohort month the query returns the cohort size and the users retained in month 0, month 1 and month 3.

```sql
WITH cohorts AS (
    SELECT
        user_id,
        DATE_TRUNC('month', first_activity_date) as cohort_month
    FROM users
),
activity AS (
    SELECT
        user_id,
        DATE_TRUNC('month', activity_date) as activity_month
    FROM user_activity
)
SELECT
    c.cohort_month,
    COUNT(DISTINCT c.user_id) as cohort_size,
    COUNT(DISTINCT CASE
        WHEN a.activity_month = c.cohort_month THEN a.user_id
    END) as month_0,
    COUNT(DISTINCT CASE
        WHEN a.activity_month = c.cohort_month + INTERVAL '1 month' THEN a.user_id
    END) as month_1,
    COUNT(DISTINCT CASE
        WHEN a.activity_month = c.cohort_month + INTERVAL '3 months' THEN a.user_id
    END) as month_3
FROM cohorts c
LEFT JOIN activity a ON c.user_id = a.user_id
GROUP BY c.cohort_month
ORDER BY c.cohort_month;
```